One enormous prompt currently handles everything in Ravi's translation-agency pipeline: sorting incoming jobs, drafting, and checking. He is unsure whether to split it into fixed steps or let Claude work with tools more freely.

The "Agents and workflows" module of the Claude Academy course "Claude with Google Cloud's Vertex AI" addresses that choice. After its opening lesson, it covers three workflow types in separate lessons: parallelization workflows, chaining workflows and routing workflows. It then moves to agents and tools, environment inspection, and a comparison lesson titled "Workflows vs agents".

Ravi can look at routing for sorting jobs and at chaining for draft-then-check, and use the comparison lesson to weigh the two approaches. Right after "Workflows vs agents" comes the 5-minute quiz on agents and workflows, which is quiz 8 of 9 in the course. The final assessment quiz follows it.